Amara runs operations for a translation bureau on a Claude Team plan. She added a seat for a new project coordinator this week, then looked at the balance that her developer draws on for automated calls to Claude. It had not moved, and she wondered whether something had failed.

Nothing failed. That balance is the Claude Team plan's pool of monthly credits for the Claude API, which combines the credits for all seats. The pool follows the seat count, but it is calculated from the seats on the plan each time credits are deposited. A seat added after a deposit therefore increases the next cycle's credits, not the amount already deposited. Amara should look for the higher figure at the next deposit. She should also remember that the pooled monthly balance is capped at $500, so added seats raise it only up to that amount.